**Keeping Claude's web search inside ZDR or HIPAA readiness**

Real-time search results can be returned in a Claude Messages API response under HIPAA readiness, Legacy zero data retention, or the beta Enterprise Frontier Safeguards ZDR, provided dynamic filtering is not in use. That filtering depends on code execution and is marked "No" for every one of those arrangements. To disable it, add this field to the tool definition:

```json
"allowed_callers": ["direct"]
```

The tool is `web_search`, and the versions that filter dynamically by default are `web_search_20260209` and later.